**Q: I assumed that once Claude Code writes out a debugging plan, it works through every step no matter what it finds. Is that how it goes?**

No, the plan changes as results come in. Lydia Hallie, a member of technical staff on the Claude Code team, gives an example in her July 7, 2026 article "Choosing a Claude model and effort level in Claude Code." Suppose Claude plans to test three hypotheses and step 1 finds the bug. Investigating hypotheses 2 and 3 may no longer be necessary, so Claude will typically say so explicitly, along the lines of "the first check found it, so the remaining checks aren't needed", and skip ahead. In Claude Code you see this happen when the task list gets revised mid-run.